Consider a backend that was written against the OpenAI SDK and now sends its requests to Claude. SDK tracing will not record its calls, since that form of OpenTelemetry tracing applies only to clients built on the Anthropic SDK. The same limit holds for every other non-Anthropic client. What such a backend needs is API tracing, the option that works with any client, the OpenAI SDK among them.